**Comparing the two uses of IDC Quanta**

IDC Quanta, a plugin listed in the Claude marketplace, covers market intelligence and technology sourcing. The two uses serve different purposes, and its listing describes them in different terms.

| | Market intelligence | Technology sourcing |
|---|---|---|
| What the user does | Asks Claude about markets, vendors and spending | Gets help choosing a technology |
| What it covers | Market size, growth and forecasts; vendor revenue, share and rankings; IT and vertical spending; MarketScape positioning; competitive strategy | Requirements; a scored vendor shortlist; an RFP (request for proposal); negotiation preparation |
| IDC subscription | Required | Required |

Vendors figure in both columns, in different roles. A market intelligence question about vendors concerns their revenue, share, rankings or MarketScape positioning. In sourcing, vendors appear on a scored shortlist that helps the user pick a technology.

A few cases show where a request falls. Someone who wants to know how large a market is and what growth is forecast for it is asking a market intelligence question. So is someone asking about spending in a vertical or about competitive strategy. Someone who needs to set out requirements, put together an RFP or get ready for a negotiation is using the sourcing side.

The two uses share a foundation. The listing at claude.com/marketplace/plugins/idc-quanta says that the plugin is grounded in live IDC data with cited sources, and it states that an IDC subscription is required.